# Questions and answers: must a team use the product-management plugin's included tools?

These answers concern the product-management plugin in Anthropic's `knowledge-work-plugins` repository on GitHub. An MCP server is the connector for a tool, and a name that starts with `~~` is a placeholder for a category of tool.

**Is the plugin tied to particular products?**
No. Its CONNECTORS.md file describes plugins as tool-agnostic, meaning that workflows are written in terms of categories such as project tracker, design and product analytics rather than specific products.

**What does `.mcp.json` do, then?**
It pre-configures specific MCP servers. According to CONNECTORS.md, any MCP server in the same category works as well.

**Our documentation is in Guru. Where does it fit?**
Guru is one of three other options listed for `~~knowledge base`, alongside Confluence and Coda. The server included for that category is Notion.

**We collect feature requests in Canny. Is it included?**
Canny is listed as another option for `~~user feedback`, as are Productboard and UserVoice. Intercom is the included server.

**Which tool comes with the plugin for competitive intelligence?**
Similarweb is included under `~~competitive intelligence`. Crayon and Klue are the two other options that the plugin names.

**What if our tool appears in neither list?**
The stated condition is that the tool has an MCP server in the relevant category. A knowledge base, feedback tool or competitive intelligence product that meets this condition works for its category, even when the plugin does not name it.